**I was going to look up our tracing vendor's key later from the saved Claude destination. It'll still be readable in the Console, right?**

It won't be. After you save an OpenTelemetry destination, the Claude Console doesn't show its **Request headers** values again, so keep your own copy of the key. **Request headers** are the headers that the Claude API sends with each request to your observability platform, for example the platform's API key header. Put credentials only in header values, and keep them out of header names, the endpoint URLs and the destination's name.